If your Claude Managed Agents event loop returns early because a stream ended mid-turn, the session tool runner paired with it stops too. The loop, called `followSession` here and written by you, therefore has to keep reconnecting until the turn finishes. The coupling comes from the TypeScript pattern below: `.finally(() => runner.abort())` stops the runner from `client.beta.sessions.events.toolRunner`, `runTools()` iterates that runner, and `stop` is an `AbortController` whose signal `followSession` hands to its requests.

```typescript
const stop = new AbortController();
try {
  await Promise.all([runTools(), followSession(stop.signal).finally(() => runner.abort())]);
} finally {
  stop.abort();
}
```